**The hook-development skill in plugin-dev**

The hook-development skill, at version 0.1.0, is one of the skills that make up the plugin-dev toolkit in the GitHub repository anthropics/claude-plugins-official. Its file is `plugins/plugin-dev/skills/hook-development/SKILL.md`. The skill offers guidance on creating and implementing hooks for Claude Code plugins, where a hook is an automation script that runs in response to a Claude Code event. Its stated focus is the advanced prompt-based hooks API.